When Anthropic has verified a developer's identity, plugins from that developer carry the Verified developer tier in the Claude marketplace. One plugin showing this tier is a collection of 12 skills for Google Sheets listed in the Databases category. Its developer is Automations.app, and it is published under the name Google Sheets Skills - Automations.app.